# Troubleshooting: "Was the MCP HTTP+SSE transport removed on 2026-09-03?"

**Symptom.** A team runs a Model Context Protocol (MCP) server on the HTTP+SSE transport, sees the date 2026-09-03 attached to it, and concludes that the transport leaves the specification on that day.

**Cause.** The date is being read as a removal date. The earliest removal of HTTP+SSE is the first specification revision released on or after 2026-09-03, so it is tied to a release and not to the calendar day. An earliest removal also marks only eligibility. The Core Maintainers decide on the actual removal while preparing a release, and they may do it later.

**How to check the real status.** Look at the Deprecated Features registry in the MCP specification. When a Deprecated feature is removed, its row moves into the registry's Removed part with a link to the changelog entry that records the removal. As of revision `2026-07-28`, nothing has been removed under the feature lifecycle and deprecation policy, and HTTP+SSE is listed as Deprecated.

**A related confusion.** The registry gives `2025-03-26` as the revision in which HTTP+SSE was deprecated, yet it cites SEP-2596, the lifecycle policy. The transport had been described as deprecated before that policy existed. SEP-2596 reclassifies it as Deprecated under its transition provisions, and does the same for the Sampling `includeContext` values `"thisServer"` and `"allServers"`.

**Fix.** Move the server to the Streamable HTTP transport, which is the migration path for HTTP+SSE. Existing implementations SHOULD migrate before the earliest removal, so the possibility of a later removal decision does not shift the target.